Picking a model for agent sessions that run on your own workers means choosing from a fixed list. The Opus options are `claude-opus-5-6`, `claude-opus-5-5`, `claude-opus-5`, `claude-opus-4-8`, `claude-opus-4-7`, `claude-opus-4-6` and `claude-opus-4-5-20251101`. For Sonnet there are `claude-sonnet-5-6`, `claude-sonnet-5-5`, `claude-sonnet-5` and `claude-sonnet-4-6`, and for Haiku `claude-haiku-5-5` and `claude-haiku-4-5-20251001`. The list also holds `claude-fable-5-2`, `claude-fable-5-1`, `claude-fable-5`, `claude-mythos-5-2`, `claude-mythos-5-1`, `claude-mythos-5` and `claude-mythos-preview`. These are the supported models of Claude Managed Agents, which is in beta, self-hosted worker monitoring and stopping included, under the header `managed-agents-2026-04-01`.